"What key setups do we already have, and how do I look at just one of them?" Mei Lin asks this in her first week as a site reliability engineer at a game studio that uses the Claude API. Two read operations among the beta External Keys endpoints answer her:

```
GET /v1/organizations/external_keys
GET /v1/organizations/external_keys/{external_key_id}
```

The first, List External Keys, returns the external key configs in the caller's organization, which gives her the overview. The second, Get External Key, retrieves a single external key config in the caller's organization by its ID. She replaces `{external_key_id}` with the ID of the config she cares about. Both calls are scoped to the organization making the request, so what Mei Lin sees belongs to her studio's organization.